**Pull request: move the trip planner from a fixed thinking budget to adaptive thinking**

**Current code (Python SDK, Claude Messages API).** The planner calls Claude Haiku 4.5 with extended thinking, the deprecated mode that sets a reasoning budget on every request:

```python
response = client.messages.create(
    model="claude-haiku-4-5",
    max_tokens=16000,
    thinking={"type": "enabled", "budget_tokens": 10000},
    messages=[{"role": "user", "content": prompt}],
)

for block in response.content:
    match block.type:
        case "thinking":
            log_reasoning(block.thinking)
        case "text":
            show_itinerary(block.text)
```

The helpers `log_reasoning` and `show_itinerary` are ours. The loop sends the `thinking` field of `"thinking"` blocks to the first and the `text` field of `"text"` blocks to the second.

**Why change it.** We are moving this feature to a model that accepts adaptive thinking. A budget is justified in two situations only: the model rejects adaptive thinking, or the code is waiting to be migrated. Neither will apply, and a model that takes both modes should still get adaptive thinking.

**The change.** The budget is removed and the type is switched:

```python
thinking={"type": "adaptive"}
```

We also pick an effort level, which becomes our control over depth and cost.

**For reviewers.**

- The migration changes some behavior, so please compare sample itineraries from before and after.
- The planned port to Managed Agents could not have kept the old setting. A thinking budget can be set only on the Messages API, and a Managed Agents agent takes effort on its model instead.